A brewery's small platform team runs its inventory tools, a batch scheduler and several test jobs in one Kubernetes cluster. While preparing to give Claude access to the inventory tools, they assume that the component relaying Claude's requests will turn away anything else in the cluster that calls it.

That assumption is wrong for a Claude Enterprise MCP tunnel. The tunnel stack's proxy, `mcp-proxy`, performs no authentication of its caller. A test job that can open a connection to the proxy can therefore reach the MCP servers behind it.

The Helm chart includes a NetworkPolicy that blocks all ingress to the tunnel's pods, but the policy takes effect only when the cluster's network plugin enforces it. Before installing, the team should confirm that their plugin does. Without that enforcement, the chart's policy leaves the proxy reachable by other processes.